Yusuf sets up Claude Code for a coding workshop where the assistant should only talk and never run a tool. He began typing every tool name into a block list and wasn't sure he had them all or had spelled them correctly.

Deny rules, the permission rules that block tools, can take a pattern instead. Claude Code 2.1.166, released June 6, 2026, added glob pattern support in the tool-name position of deny rules. One rule denies all tools:

```
"*"
```

The support is not symmetric: allow rules reject non-MCP globs, so Yusuf cannot use the same wildcard to permit everything. The release also helped with his spelling worry, because an unknown tool name in a deny rule produces a warning at startup. He replaces his list with the `"*"` deny rule.